Knowing that a cloud is supported answers only half of the question for an agent that reads webpages or moves a mouse. Google Cloud customers have Claude Models on Google Cloud in Anthropic managed and Google managed forms. AWS customers have Amazon Bedrock and Claude Platform on AWS. Microsoft Foundry comes hosted on Anthropic or on Azure, and the Claude API is supported too. The other half is the model, since the supported set depends on the platform. This pairing of platform and model governs the beta browser and computer use toolsets in the Python and TypeScript SDKs.